To find employees who have never tried Cowork, a developer at a shipping insurer checks whether the Cowork block on each user record is missing. The check matches nobody.

In the Claude Enterprise Analytics API, per-product metric objects, such as Office Agent or Cowork metrics on a user-activity record, are always present on every record. An organization with no usage of a product sees zero counts instead of a `null` object, so the test should look at the counts. Chat and Cowork unified is the exception: on deployments that do not offer it, its fields are left out of the response. Individual fields inside an object can still be `null`, which means the value is not available. For example, `distinct_skills_used_count` in `chat_metrics` is `null` when user activity is filtered by project. Such a value should not be displayed or stored as zero.